**Q: I was poking around `created_by` on my Bedrock agent resource and noticed `person_actor`. I assumed it would give me an ARN like the other actor types do. Does it?**

It does not. In the Anthropic Terraform provider's `anthropic_beta_bedrock_agent` resource, which represents a Managed Agents agent on Amazon Bedrock, `created_by.person_actor` has two read-only strings, and neither is an ARN. The first, `issuer`, is the person's identity provider. The second, `subject`, is the person's subject at that identity provider, so it is read in relation to the provider that `issuer` names. The other three nested attributes of `created_by`, namely `iam_user_actor`, `role_actor` and `root_user_actor`, each have an `arn` field, which makes `person_actor` the only one without it.